**Q: I've used Zoom's master scopes before and assumed `recording:master` covers every recording API, transcripts included. Does it?**

It doesn't list the transcript call. `recording:master` is the classic OAuth scope that views and manages sub accounts' user recordings. The Zoom plugin's `classic-scopes.md` reference, in Anthropic's `knowledge-work-plugins` repository, associates it with List all recordings, List an account's recordings, List archived files and Get meeting recordings. It also covers deleting and recovering recordings, getting and updating meeting recording settings, and managing recording registrants and registration questions. Get a meeting transcript is missing from that list, though it appears under `recording:read`, `recording:read:admin`, `recording:write` and `recording:write:admin`.